The lost-and-found desk at a ski resort photographs about 180 gloves, goggles and helmets each weekend. A staff member tried dragging them into claude.ai and had to split the job into many messages, because the app allows 20 images per message, each up to 10 MB. The resort's developer now wants to send the whole weekend's photos in one call.

The Claude API allows far more, and the cap depends on the model's context window. Models with a 200k-token context window accept up to 100 images per request, and all other models accept up to 600. So 180 photos need at least two requests on a 200k-token model and fit within the count on any other. The request size limit can be reached first, and a stricter per-image dimension limit applies above 20 images.